Zingage, a Claude-powered home care platform, addresses a manual routine described in Anthropic's case study. Before Zingage, when a caregiver called out sick for a night shift, a manager had to wake up, check the electronic medical record (EMR) by hand for replacements, call ten caregivers one by one, get seven voicemails, and document everything for Medicaid compliance. CEO Victor Hunt said: "Agencies had managers sleeping next to their phones, running five-person on-call rotations costing $300K or more per year just to fill last-minute call-outs."